Step 12 of the earnings-analysis skill's workflow, in the earnings-reviewer plugin of Anthropic's financial-services repository, calls for 8-12 charts that focus on quarterly trends and what's new. Three style guidelines apply. Charts should focus on trends, meaning quarterly progression. They should highlight changes, such as beats, misses and estimate revisions. They should also stay simple and clear, because an earnings update is a fast-turnaround report.